What goes in the audience field? The developer of a choir-rehearsal planner, wiring up login with Claude accounts, was about to guess by typing a hostname into his AWS token configuration. No guess is needed. His app uses signing in with Claude, a beta feature, and authenticates with client assertions, which are short-lived JWTs that an identity provider issues to the back end. After he selects the provider, sets which tokens match, and clicks **Save**, the app's **Client authentication** tab in the Claude Console displays the **Expected audience**. The identity provider must issue assertions with exactly that value in the `aud` claim. Their lifetime should be short and within the issuer's maximum lifetime, which is 1 hour by default, because anyone who intercepts a client assertion can use it until it expires.